The maintainer of a team's Claude Code add-ons has written one that only a few colleagues need. He wants it to stay switched off until someone chooses to use it.

Since Claude Code 2.1.154, plugins can declare `defaultEnabled: false`, either in `plugin.json` or in a marketplace entry:

```json
{
  "defaultEnabled": false
}
```

Colleagues who want the plugin enable it with `/plugin` or `claude plugin enable`. One condition matters to him: dependencies of enabled plugins are still enabled automatically, so his plugin comes on if an enabled plugin depends on it.

That release also changed the `/plugin` Discover tab. It began pinning plugins whose relevance signals match the current directory, marking them with a "suggested for this directory" annotation.